Claude Tag in Slack received two updates in the Claude Code 2.1.281 changelog. After someone presses Stop, a short line appears in the Slack thread naming who stopped Claude's response and saying to mention @Claude to continue. When Claude is asked in a thread for its routine list, it now shows that thread's own scheduled tasks by default instead of every routine in the channel.